**Q: I spend half my week squeezing company snapshots onto single slides for pitch books, and our template has strict margins. Can Anthropic's Investment Banking Plugin make those pages, and what would they look like?**

The command for that job is `/one-pager [company]`, part of the Investment Banking Plugin in Anthropic's anthropics/financial-services repository. It creates a one-page strip profile for pitch books, meaning a company profile on a single slide built on a PPT template.

```
/one-pager Target
```

The slide is divided into four quadrants: Overview, Business, Financials, and Ownership. As for your formatting concern, the output respects the template's margins and branding. In the example, `Target` stands for the company you want profiled.